The Polywhaler plugin for Claude, which tracks large trades on Polymarket and Kalshi, includes these trade and wallet tools:

```
get_trade
list_trades
list_wallet_trades
get_wallet
get_wallet_positions
get_wallet_score_history
get_wallet_clusters
list_clusters
list_aggregated_positions
add_to_watchlist
```

Clusters are groups of wallets that appear to be one trader. Apart from the watchlist, every tool in the plugin is read only, and each call counts as one request against the account's daily API quota.